**A rising bill and no idea where the tokens go**

Sam maintains a nonprofit's volunteer-matching service alone. It calls the Claude API from a dozen places, and he has been adding print statements to guess which calls are expensive.

Claude Code has a shortcut. Its `/claude-api` skill carries current Claude API documentation and can wire cost levers, such as prompt caching or batching, into his code. To start, he runs this in Claude Code:

```
/claude-api cost-optimize
```

The command profiles where spend goes and proposes cost levers one change at a time. That pace suits careful optimization, because not every lever fits every workload and some that look promising lower accuracy in practice. Sam should test each proposed change against an eval, a fixed set of cases with expected answers, so he can tell a saving from a regression.